Grace, a deputy director at a workforce agency, has been asked whether her caseworkers can start using Claude on Monday. She wants one view of everything that is and isn't ready before she answers.

The **Finish** step gives her that view. It is the last step of the Claude for Government organization setup wizard, and it shows the full readiness checklist for the organization. The documentation for the Readiness page explains what the checks mean. As the organization owner, Grace clicks **Resume setup** in the organization admin portal's banner, goes through to Finish, and reviews the checklist. The banner, which reads **A few steps remain before your team can use Claude**, goes away once every required item is complete.